**Which Claude models on Bedrock support `eu` but not `jp`? And do those have `au`?**

Six models on Amazon Bedrock's `bedrock-runtime` endpoint fit, and half of them take `au`. These values are inference profile prefixes, placed before the base model ID to set where AWS routes the request.

Three models take `global`, `us` and `eu` only:

- Claude Fable 5.2: `anthropic.claude-fable-5-2`
- Claude Mythos 5.2 (limited availability): `anthropic.claude-mythos-5-2`
- Claude Opus 4.5 (deprecated): `anthropic.claude-opus-4-5-20251101-v1:0`

Another three take `global`, `us`, `eu` and `au`, but not `jp`:

- Claude Opus 5: `anthropic.claude-opus-5`
- Claude Opus 4.6: `anthropic.claude-opus-4-6-v1`
- Claude Sonnet 5: `anthropic.claude-sonnet-5`

So `au.anthropic.claude-opus-5` is a valid combination, while Claude Fable 5.2 has no `au` prefix.